To get finished files from Claude, either as downloads or saved directly to Google Drive, a user first had to switch on a setting, as Anthropic explained on September 9, 2025. After that the user uploaded relevant files or described the need, and steered Claude's work through chat. The setting sat under Settings > Features > Experimental and was named "Upgraded file creation and analysis", the toggle for Claude's file creation feature.